**Q: We just rolled out our Claude apps gateway, but one developer runs `/login` in Claude Code and gets the normal account picker. Where is the gateway option?**

That machine doesn't have the gateway login configured. When neither `forceLoginMethod` nor `forceLoginGatewayUrl` is set in the managed settings on a device, `/login` in Claude Code shows the standard account picker instead of the **Cloud gateway** screen. Managed settings are the administrator-deployed settings for Claude Code, so the problem sits with your device rollout rather than with anything the developer typed. Deploy the managed settings file to that device. With the file in place, the developer can run `/login` again and look for the **Cloud gateway** screen.